Wflow is a plugin listed in the Claude marketplace on claude.com. It supplies agent skills for the document approval workflows of wflow.com. The plugin has one stated requirement: it needs the wflow MCP server. Along with its skills, the plugin includes a Wflow connection that points to `mcp.wflow.com`.